A limit reset in Claude can be used at a time of the holder's choosing while the offer is valid, with no need to reach a limit first. The action is final, however: once the reset has been used, it can't be undone. Limit resets are offers given occasionally to eligible plans, and each restores usage according to its type, which is five-hour, weekly or Fable.